A wrong issuer, an overlong token lifetime, a mismatched audience and a mismatched claim name are the most common Azure-side reasons that Anthropic refuses to exchange a Microsoft Entra token under Workload Identity Federation. They look alike from the workload, because the Claude API answers with an opaque `401` `authentication_error` whose message is `Authentication failed`. Decoding the Entra token lets you check each one. For the deny reason itself, open the authentication history page in the Claude Console (`platform.claude.com/keys/workload-identity?tab=history`).